**Q: The Access Transparency event has an `id` at the top and another inside `resource_details`. Which one matches my Claude API call?**

The nested one. In an `anthropic_access` event, which Access Transparency writes to the Compliance API Activity Feed when an Anthropic employee views covered content, `resource_details.id` holds a message ID beginning with `msg_`. It is the same value that the Messages API returns in the `id` field of every response body, so it identifies the request that was viewed. This excerpt shows the two fields:

```json
{
  "id": "activity_01AbCdEfGhJkMnPqRsTuVwXy",
  "type": "anthropic_access",
  "resource_details": { "type": "message", "id": "msg_0ExampleExampleExample" }
}
```

Compare `msg_0ExampleExampleExample`, not the `activity_` value, with the response IDs that you have stored.